VulnCheck found that nearly 29% of the vulnerabilities first known to be exploited in 2025 were under attack on or before the day their CVE was published. Anthropic Cybersecurity Lead Michael Moore cited this on December 18, 2026 to show that there will be times when no patch exists. He advises deciding ahead of time which mitigations can be applied within hours, such as disabling a feature, restricting access, or taking a system offline. He also recommends asking vendors how quickly they ship fixes and writing the answer into contracts.